A team building a Claude-powered essay-scoring tool cares whether the same essay gets the same mark on repeated runs. That figure describes a group of runs, so it has no natural place on a single result row. The developer has been describing it in sentences such as "version two feels steadier."

The Claude API skill's hill-climbing workflow (`/claude-api hillclimb`), which scores successive variants of an app against a fixed eval, has a home for such numbers. Metrics that are inherently aggregates, computed across cases rather than per row, go into a per-variant comparison table in `metrics.md`. Consistency between reps (repeated runs of a case) is one example.

The rule that every number behind a recommendation must be on record applies to aggregates too, and the table records the actual comparison. The full report viewer, built by `build-report.mjs`, renders it.